**Our runtime numbers kept climbing after the agent's turn had already stopped. Is that a metering bug?**

Probably not. In a Claude Managed Agents session (beta) with async tools, the agent makes its tool calls through scripts, and most stops leave those scripts open. They carry on without any time limit, the thread's status remains `running` for as long as they work, and runtime accrues during that whole stretch. A stopped turn is therefore not the same thing as a quiet thread. When you want the work to end, interrupt the agent, which makes the server end the scripts and close their open calls. The budget stop differs in one respect: at the budget, the server ends some scripts on its own.